**Scope and lifetime of element references**

Element references, the `[ref_2]`-style tags in `read_page` and `find` output of the Claude API's browser use tool (`browser_toolset_20260801`), belong to the tab that produced them. They remain valid until that tab navigates or its DOM changes materially. The executor that assigns them must leave the numbers it has already handed out for a tab unchanged until the tab navigates. Renumbering earlier would silently invalidate references that Claude still holds.